**Recording a change to a file that did not exist before**

Some rounds of eval hill-climbing on a Claude-powered app create an artifact from nothing, such as a first skill file. Without a prior version, the round diffs the new file against `/dev/null`. Either way, new file or existing one, the edit lands in the real codebase, and the round needs a saved diff that shows what changed and can be backed out cleanly. The `/claude-api hillclimb` loop saves that diff in the round's directory as `vN/change.patch`.